**I thought the Claude Desktop app was Mac and Windows only. Are Linux users stuck with the terminal if they want Claude Code?**

Not on Ubuntu or Debian. Claude Desktop has a Linux version, currently in beta, and those are the two distributions it is offered for. You can install it with apt or from a .deb package. After the install, launch Claude, sign in, and click the **Code** tab, which is where Claude Code appears in the desktop app. Keep the beta label in mind when deciding whether to rely on it, since the macOS and Windows downloads don't carry that label.